A solo practitioner added her document store to a configuration file and expected her assistant to list it as working. She got a hollow circle beside it and asks why. The cold-start-interview skill of Anthropic's privacy-legal plugin (claude-for-legal repository) sets a strict rule for probing integrations. Claude is told to report ✓ only when a tool call through MCP, the Model Context Protocol that connects Claude to outside tools, actually succeeded. A connector that is configured but untested is marked ⚪, with a one-line how-to for confirming it. The skill forbids reporting ✓ from `.mcp.json` declarations alone, because that "misleads users into thinking something is wired up when it isn't." Her next step is to follow the one-line how-to; running `/privacy-legal:cold-start-interview --check-integrations` repeats the check.